Researchers in chemistry, neuroscience and ML (machine learning) research fall within the reach of an Anthropic app whose starter catalog leans toward biology. Computational and dry-lab biologists are the users it was built for first, while its core extends to those three other fields. That app is Claude Science, Anthropic's agentic research application for scientific workflows.